An upload from the Anthropic Go SDK that reaches the Claude API labeled `application/octet-stream` came from a reader with no `ContentType()` method, since that's the value the SDK falls back on. File data travels as a part of a multipart form, and the parameter that carries it, such as the `File` field of `anthropic.FileUploadParams`, is declared as an `io.Reader`. Any reader can provide the bytes, but the content type changes only when the reader offers `ContentType()`.